**Our system closes every stop at shift end, even when the machine is still broken. Am I right that the morning plant pulse allows for that?**

Yes. Because some systems close every stop at the end of a shift, `pulse_compute.py`, the compute engine behind the morning-plant-pulse skill in Anthropic's Claude for Manufacturing plugin, can treat a closed stop as open. Last night's final stop counts as open when its end time can be read and it ran an hour or more on one machine alone. A second rule covers far-future end dates: a stop whose end is more than a year ahead counts as open even when several machines share it. An open stop in the newest export puts a machine on the engine's `down` line of down machines.